**Securing AWS Access for Zoom Video SDK BYOS**

Bring Your Own Storage (BYOS) lets the Zoom Video SDK upload cloud recordings directly to a customer's Amazon S3 bucket, which means Zoom needs a way to authenticate to that customer's AWS account. Two methods exist. The simpler one is an AWS access key. The other is Cross Account Access, in which the customer supplies the ARN of an IAM role. The BYOS guide in the partner-built Zoom plugin of Anthropic's knowledge-work-plugins repository recommends Cross Account Access over access keys when possible.

The guide also advises setting the External ID to your Zoom account ID, which it says prevents the confused deputy problem. The External ID appears as a condition in the role's trust relationship:

```json
{
  "Version": "2012-10-17",
  "Statement": [
    {
      "Effect": "Allow",
      "Principal": {
        "AWS": "Zoom_ARN"
      },
      "Action": "sts:AssumeRole",
      "Condition": {
        "StringEquals": {
          "sts:ExternalId": "YOUR_ZOOM_ACCOUNT_ID"
        }
      }
    }
  ]
}
```

The role's permissions need attention in both directions. IAM roles should be audited regularly for least privilege, according to the guide, yet a policy that grants too little also causes trouble. A "Permission denied" error comes from missing S3 permissions, and the fix is to check that the IAM policy has all required actions. The guide's policy allows `s3:ListBucket` and `s3:GetBucketLocation` on the bucket, and `s3:GetObject`, `s3:PutObject` and `s3:DeleteObject` on the objects in it.

Two more recommendations concern the bucket itself. S3 encryption should be enabled, with SSE-S3 or SSE-KMS as the named options, and bucket versioning should be enabled for recovery.